For the third time this week, Hannah has told Claude Code that her Next.js app should use server actions instead of API routes. Claude fixes the code when she says so, but in a new session she finds herself typing the same correction again.

A correction that keeps recurring should be saved to memory, meaning the CLAUDE.md file, the Markdown file that Claude Code reads automatically whenever a session starts. Hannah does not have to edit it by hand. She explicitly asks Claude to save the rule, with a message such as:

```
Always use server actions instead of API routes. Save that rule to memory.
```

The rule goes into CLAUDE.md, and the next time she opens the project, Claude will know it.